Speed matters in a flashcard app where students flip a card and expect a definition right away. Its developer's trick was one sentence in the prompt, "answer directly without deliberating," and Claude Fable 5.1 usually obeyed it. Since the move to Claude Fable 5.2, the model reasons before answering despite that sentence.

This matches Anthropic's testing, in which such a line didn't stop Claude Fable 5.2 from thinking at `medium` effort and above. The control that fits is the effort parameter, which sets how deeply the model thinks. Claude Fable 5.2 supports five effort levels and defaults to `high`.

The developer deletes the sentence and lowers the effort level. Switching thinking off isn't an option: adaptive thinking is always on for Claude Fable 5.2, and `thinking: {type: "disabled"}` returns a 400 error.